A student teacher planning an opinion-writing lesson has found two organizers she likes. Both ask students to sort their reasons under a claim, and she is tempted to print the pair for the students working below grade level.

The ELA rules in Anthropic's `k12-lesson-differentiation` skill, which adapts lessons into tiered versions, would keep just one. They instruct Claude to pick a primary scaffold first, meaning the main support for the task, and to add a second only if it contributes a genuinely different mode. The example given is a visual organizer plus a linguistic frame. If the second scaffold asks the student to do the same mental work as the primary one, it is dropped.

This follows from the skill's view that over-scaffolding moves cognitive load onto navigating supports. She could keep one organizer and pair it with a sentence frame such as "My claim is ______. One reason is ______."